A procurement director rolling out new tooling asks what happens, step by step, after quality blames a vendor and the finding lands on the purchasing side.

In the claude-for-manufacturing plugin, that moment is the closing step of Chain 5, the chain that runs from a supplier-caused escape to an alternate source. The `supplier-quote-request` skill receives the supplier-caused flag from `root-cause-capa` and does four things in order:

1. Check the gate. With no `approved` state, there is no outbound package.
2. Verify the revision against the ERP item master. A mismatch is a hard stop.
3. Flag single-source risk, where the implicated supplier is the part's only qualified one.
4. Note requalification lead time, because an alternate cannot just start shipping.

The first two steps can halt the work. The last two give the director information about supply risk and timing.